The address mcp.zebrabi.com is where one of the connectors available through the Claude marketplace connects. It comes bundled inside a plugin whose skills rely on it to create interactive charts and tables of business data. That connector is the Zebra BI MCP connector, and the plugin that includes it is Zebra BI.